The Intuit QuickBooks plugin in Claude connects to a QuickBooks account the first time it is used. When Claude asks to connect QuickBooks, the user signs in with their Intuit account, chooses the company to use with Claude, and selects the permissions to grant. A person who is new to QuickBooks can ask Claude for help creating an account. The plugin is available in the United States on web and desktop.